To set a new gallery order in a Zoom Meeting SDK app on Windows, the code begins, adds and commits. Beginning wipes whatever order was prepared earlier and uses `SetVideoOrderTransactionBegin()`. Adding assigns one user to one position per call through `AddVideoToOrder(userId, position)`. Committing closes the sequence with `SetVideoOrderTransactionCommit()`. At the first and last steps the app tests the returned `SDKError` against `SDKERR_SUCCESS`, returning early if the begin call failed. The Zoom plugin's `video-advanced.md` guide names this the transaction pattern of `ISetVideoOrderHelper`.

```cpp
SDKError err = orderHelper->SetVideoOrderTransactionBegin();
if (err != SDKERR_SUCCESS) return;
orderHelper->AddVideoToOrder(hostUserId, 0);
err = orderHelper->SetVideoOrderTransactionCommit();
```